**Q: I'm adding an "Eligible customers" workspace in the Claude Console so we can offer zero data retention on Covered Models. How do I create it, and will it pick up the limits from our existing workspaces?**

Go to the Workspaces page in the Claude Console, click "Create workspace," enter a name such as "Eligible customers," and click "Create workspace" again to finish. Repeat this for the other two groups in the Legacy ZDR (zero data retention) setup, "All other customers" and "Internal."

As for limits, no: new workspaces don't copy settings from your other workspaces. Check data residency, spend limits, and rate limits on each new workspace before you send traffic through it. You need to be signed in as an organization Admin or Owner for this setup.